A research librarian, Joanne, asked Claude to "put these papers in a Word document" for a faculty member. She downloaded and opened the file and found it accurate but visually ordinary, and she was about to spend an hour restyling it by hand.

The wording of the prompt is what to change. Without design cues, Claude opts for default styling in the documents it creates. With specific prompting, Claude can apply unique typography, color and formatting choices. Phrases such as "beautifully designed", "premium research tool" and "clear visual hierarchy" serve as those cues. Joanne can rewrite her request this way:

```
Organize everything into a beautifully designed Word document that feels like a premium research tool, with clear visual hierarchy, color-coding by study type, and space for notes.
```

She judges the result in the downloaded file, because in-chat previews show only basic structure.